You scale the servers to zero during a Kubernetes rollback of self-hosted Claude Managed Agents, and something starts them again. A tool managing the deployment can cause this, and it can revert your edits as well. Prevent it by disabling that tool's automated sync ahead of the redeploy, keeping it disabled until the deployment is fully running and the tool's source reflects what is deployed. Argo CD is one example of such a tool.